**Q: Does Claude's thinking take up context? And can it affect my prompt cache?**

Yes to both. On the Claude API, thinking (the reasoning Claude does before answering) counts against the context window. It also interacts with prompt caching, and some changes invalidate the cache, which costs you cache hits.

Take care with where you place a cache breakpoint. Setting `cache_control` on a thinking block returns a 400 error:

```text
messages.{i}.content.{j}.thinking.cache_control: Extra inputs are not permitted
```

Move `cache_control` to a later block, and the thinking ahead of that block gets cached along with it. To see how many of a response's output tokens went to thinking, read `usage.output_tokens_details.thinking_tokens`.